A game developer works in a terminal inside a dev container and launched Claude Code with permission bypassing enabled. He switches to the mode he normally uses to explore a codebase before changing it, assuming nothing will be touched. Then a file gets edited with no prompt.

That behavior is expected. The mode he switched to is plan mode, and in interactive terminal sessions with bypass permissions available, Claude can edit files and run most shell commands in plan mode without a permission prompt. By default, explicit ask rules and the critical-path removal check still apply. An ask rule such as `Bash(git push *)` therefore remains in force.

If he wants plan mode to keep its blocks in the terminal, he should start the session without `bypassPermissions` enabled.